**Q: I blocked a model for one of our roles on Claude Enterprise, but a developer still sees it in Claude Code. Is the restriction broken?**

Probably not. Check the developer's CLI version first. Claude Code CLI versions earlier than 2.1.199 still list restricted models and effort levels, but any request that uses one is rejected, so the block holds even though the option is visible. Version 2.1.199 or later supports the restrictions properly.

Claude Enterprise enforces model access and effort-level limits across most Claude products, including chat on web, desktop and mobile, Claude Cowork, and Claude Code. Two products don't support these restrictions yet: Claude in Chrome and Claude Security.